Get Slack Workspace is a beta organization endpoint of the Claude API for Claude Tag that returns one Slack workspace together with its settings. By default, the `settings` field contains what the workspace itself stores. A setting shown as null there is not set on the workspace and is inherited.

```
GET /v1/organizations/claude_tag/slack_workspaces/{id}
```